A consultant has the agent demo running on his laptop. His client runs OpenShift and asks whether everything must be rewritten for their environment.

It doesn't. The manifests in the Kubernetes tier of the Claude Agent SDK hosting cookbook are cloud-agnostic. The local `kind` cluster proves the topology, and running on EKS, AKS, GKE, OpenShift or bare metal means swapping two things: the image registry and the front door.

The registry can be ECR, ACR, GHCR, Artifact Registry or another:

```bash
REG=your.registry.example.com/claude-agent
```

The front door is how requests reach the gateway, the service that routes each session to its pod. The `gateway` Service is exposed through whatever the cluster uses for ingress, such as a cloud LoadBalancer, an Ingress controller or a service mesh gateway. Registry auth, NetworkPolicy enforcement, and TLS and auth in front of the gateway vary by environment.